**Who was on the lineup for the Code with Claude conversation comparing Claude builders across three countries, and which companies did they come from?**

Four people were listed for "Same model, three different worlds: Japan, India, Australia" at Code with Claude. They were Jason Bigman of Anthropic, Rye Smith of Spruik Co., Sumeet Doshi of HaemoLink and Yuta Hayashi of Determinant, Inc. The session was placed on the Builder stage from 13:15 to 13:45. Hayashi also appeared earlier on the day's agenda, as the speaker for "How to integrate Claude into your daily life", a Builder stage talk scheduled from 11:30 to 12:00 and presented in Japanese.